**A silent exit on older Claude Code versions**

An older Claude Code installation could quit with no explanation when its terminal interface ran into an error it couldn't recover from. No message was printed for this kind of failure in those releases. Newer releases announce the exit with a line beginning `Claude Code exited after an unrecoverable interface error`, followed by the error in parentheses. The silent behavior applied to versions earlier than v2.1.236.